An HTTP 400 from the Claude API's beta Create Workspace call has many possible causes, and `error.details.error_code` tells them apart. Besides codes such as `approval_required` and `storage_verification_failed`, that field can hold any of ten further values on a 400 response. They are `workspace_policy_violation`, `user_profile_not_found`, `storage_profile_mismatch`, `organization_not_eligible`, `key_profile_mismatch`, `grant_required`, `external_key_validation_timed_out`, `external_key_validation_failed`, `baa_confirmation_required` and `access_transparency_required`.